For three months, a gym owner has raised his social media ad budget, and each month he has paid more for every new sign-up inquiry. His instinct is to spend still more. The growth-pulse skill in Anthropic's small-business plugin warns against that. According to its thresholds file, a rising cost per lead alongside rising spend means the channel is saturating, and "more budget will not fix it."

The file also treats this as a trap for the pulse itself, the report the skill produces: recommending more budget in a saturating channel is "the most common way this pulse gives bad advice." The signal depends on both conditions together, with spend going up and cost per lead going up. The gym's ads show both, so a larger budget for that channel is the recommendation to avoid.